**Which values belong in GitHub secrets, and which tokens to prefer**

Access tokens, credentials and API keys all count as sensitive values, and each should be kept in GitHub Actions secrets rather than written into a workflow file. Where a short-lived token is possible, it is the recommended choice every time. Both pieces of advice appear in the security guidance for the Claude Code Action, the GitHub action in the anthropics/claude-code-action repository that answers questions and implements code changes on pull requests and issues.